When a newest-first (`order=desc`) read of a local session transcript hits a page too large to read, the Claude Compliance API client should change direction and not resend the request. Call `GET /v1/compliance/apps/sessions/local/{session_id}/messages` from the start with no `page`, and with `order=asc` or no `order`, then pass each `next_page` until it comes back `null`. Overlap with already stored messages is removed by comparing `id`, which stays the same. This recovery applies to the error code `transcript_page_read_limit_exceeded`.